**Looking for a "generate key" button in the Claude Console**

*I assumed Claude Platform on AWS would make the encryption key for me once CMEK was enabled. I've clicked around the Console and can't find where it generates one. What am I missing?*

You create the key yourself, in AWS. Setting up a customer-managed encryption key (CMEK) on Claude Platform on AWS happens in two places. First, create an AWS KMS key with the KMS console or the AWS CLI. Second, sign in to the Claude Console through AWS, add that key, and attach it to a workspace. The key's ARN (its Amazon Resource Name) connects the two halves, so pass it to whoever handles the Claude side. Check the key and workspace before attaching, because the attachment can't be undone.